The vault feature of Claude Managed Agents (beta) lets a developer register an end user's third-party credentials once and reference them by ID when creating a session. Its data handling status is "Not eligible" under two headings. For HIPAA, the status has no exception and applies to all Managed Agents sub-features, vaults among them. For zero data retention (ZDR), there is one carve-out: self-hosted Managed Agents under Legacy ZDR. Outside that arrangement, vaults are not ZDR-eligible.